**Omitted versus `null` in a Claude Tag update**

*Q: Years of REST habit tell me that a missing field and a null field mean roughly the same thing. True for Claude's Slack settings?*

They mean different things. In the Claude Tag API (beta, Claude Enterprise organizations only), a setting left out of a request keeps its stored value. A setting sent as `null` (`None` in Python) is cleared, so the Slack channel or workspace inherits it again.

Clearing changes real behavior, so check what will be inherited. Removing a stored `false` can turn Claude on. Removing a guest policy of `restrict`, which keeps Claude from answering while a Slack guest is in the channel, can let it answer with a guest present. Clearing a stored reply mode or a restricted runner pool environment returns `400`.